**I only got 20 profiles back from the Claude API's user profile listing. Can I ask for 500 at once?**

No, 500 is above the ceiling. The `limit` query parameter of `GET /v1/user_profiles` controls the maximum number of user profiles in one response, and it accepts values from 1 to 100. You saw 20 because that is the default when `limit` is omitted. To get the largest page allowed, set it to 100:

```bash
curl "https://api.anthropic.com/v1/user_profiles?limit=100" \
    -H 'anthropic-version: 2026-10-21' \
    -H "Authorization: Bearer $ANTHROPIC_API_KEY"
```

For anything beyond that, take the `next_page` cursor from the response and send it as the `page` parameter of the next request.